A senior accountant hesitates before merging months of small gas payments into monthly totals. She often needs to trace a total back to an individual payment, and she asks whether the detail will disappear once the entries are combined.

It will not. In TRES Finance, a rollup consolidates repetitive sub-transactions into a single aggregated entry per interval, daily or monthly, and the `tres-rollup-rules` skill in the TRES Finance plugin for Claude Code describes the operation as non-destructive. The original raw sub-transactions are always preserved.

To see them after a rule is in place, she opens the Rollup Breakdown report, where the raw sub-transactions remain visible. The aggregated entries give the ERP integration a cleaner ledger, while the individual payments stay available in that report.